**I planned to show a "Claude is calling a tool" spinner when the `tool_use` block opens, assuming that happens before any arguments exist. True for strict tools?**

Not for tools with `strict: true`. In a streamed Claude API response, the `tool_use` block for a strict call starts when its first input is ready, so the block doesn't open ahead of that input.

How early that moment comes depends on how the input is delivered. Strict input can stream one parameter at a time, or it can arrive all at once when the call ends, as it does in requests with a JSON output format and in requests that Inference hooks govern. In the all-at-once case, the block's start gives your spinner no advance notice, because the whole call arrives at the end.